Months after setting up Claude Code, Jennifer Fashola, a technical writer, couldn't remember what one of her plugins had added. She began digging through hidden folders in her home directory to work it out.

A shell command answers that for an installed plugin:

```bash
claude plugin details <plugin name>
```

It prints the `Component inventory` for the installed copy: skills and commands, agents, hooks with each hook's event, and MCP and LSP servers. This is the same inventory that `claude --plugin-dir <plugin directory> plugin details <plugin name>` produces for a cloned plugin before installation.

If Jennifer also wants to read the files, the installed copy lives under `~/.claude/plugins/cache/<marketplace>/<plugin>/<version>/`, organized by marketplace, plugin, and version.